**Checking and replacing a link to the sales database**

Hannah inherited the IT administration of a staffing agency. She wants to see whether its customer database is hooked up to Zoom, remove that hookup if it is outdated, and set up a new one.

One path in the Zoom Revenue Accelerator API covers all three steps. The CRM API connection lives at `/zra/crm/settings`, and the HTTP method selects the action:

```
GET    /zra/crm/settings   getCrmRegistration
DELETE /zra/crm/settings   unregisterCrm
POST   /zra/crm/settings   registerCrm
```

GET returns the current CRM API registration, DELETE unregisters the connection, and POST registers one. The names on the right are operation IDs from Zoom's OpenAPI document, and the base URL is `https://api.zoom.us/v2`. The Revenue Accelerator reference in the Zoom plugin (`anthropics/knowledge-work-plugins`) notes that scopes differ per operation and should be confirmed on API Hub.